**Finding a few people in a long staff list**

Marisol runs IT for a county planning department. She kept a spreadsheet of who had admin rights and who sat on which license level, and it was always out of date. When her director asked which colleagues could manage settings, she was scrolling through hundreds of names.

As an organization owner in Claude for Government, she can use the **Users** page of the organization admin portal instead. It lists everyone in the organization and is where owners manage each person's role, seat tier and usage limits. Opening **Filters** narrows the list by role, so she can show only Owners, or by seat tier. The same control can include deactivated accounts, which helps when she is looking for someone who left and no longer appears in the list.